`list_sessions()` in the Python Claude Agent SDK (`claude-agent-sdk` v0.1.51 and later) gathers session metadata by reading file stats plus the head and tail of each conversation transcript. Because it reads so little of every file, it stays fast even when the project's directory holds hundreds of them. Calling it spawns no subprocess and makes no API call.